A customer-managed key, abbreviated CMEK, is an encryption key that an organization keeps in its own key management service and that Anthropic uses to encrypt the organization's data. Three services can hold the key: AWS KMS, Google Cloud KMS and Azure Key Vault. The organization creates the key in one of them, registers it with Anthropic, and then attaches it in the Claude Console to each workspace that should use it.